**`stop_details` in the Anthropic PHP SDK beta types**

`stop_details` carries details about why a response stopped, including the fields of a refusal. In version 1.25.0 of the Anthropic PHP SDK (2026-12-22), the beta types turned `stop_details` into a union, meaning a value that can be one of several types, and added `schema_enforcement_failed` to those types. Code written against the beta types therefore has to check which type `stop_details` holds before it reads any refusal fields.